`ant auth status` reports on the current login of the `ant` CLI, the command-line tool for the Claude API. Its output confirms two things: the organization and the workspace that the CLI is logged in to.

```bash
ant auth status
```

A developer can run it before reusing the `ant auth login` credentials in a `curl` request.